**Does a forced stop kill a running tool call faster in self-hosted Managed Agents?**

*A long command is running in a session and I want it dead now. I saw the stop call has a force option, so that should cut it off instantly, yes?*

It won't. On the self-hosted Claude Managed Agents (beta) endpoint `POST /v1/environments/{environment_id}/work/{work_id}/stop`, passing `force: true` changes the bookkeeping: the work item is marked `stopped` immediately, without waiting for the worker to confirm the shutdown. The in-flight tool call ends no earlier, since the worker still learns of the stop on its next heartbeat.

The option is written `force=True` in Python, `Force = true` in C#, `.force(true)` in Java and Rust, and `--force` on the `ant` CLI.